Which proxy does a Java application's Claude API client use when nothing in the code names one? The Anthropic Java SDK defers to the Java Virtual Machine. A deployment that already configures its proxy at the JVM level can therefore leave the `proxy()` builder method uncalled. The settings in question are the JVM's own proxy settings, for example `-Dhttps.proxyHost`.